**Raising a spend limit from inside a smart report**

When a spend limit is holding back someone's work with Claude, a smart report on a Claude Enterprise plan can flag it. Smart reports analyze how a team uses Claude, and these people are identified under Recommendations. Lifting the limit from within the report takes billing permission plus the report's attributed view. A viewer who is missing either one can't raise the limit there.